Kenji, a game developer, has spent the afternoon tracing a physics bug with Claude Code, and his machine holds edits he has not pushed. When the next build report comes in, he wants it handled by the Claude that knows this history.

Where the work lands decides the feature. Cloud sessions run in a fresh sandbox cloned from GitHub, and Claude Tag spawns a cloud session from an `@Claude` mention in a channel or thread. Both start something new. Claude Code channels, MCP servers that push events, deliver the report to the local session already open on his machine.

Kenji therefore uses a channel, opted in with `--channels`, and keeps the session open, since events arrive only then. Channels are a research preview that requires claude.ai or Console API key authentication, excludes Amazon Bedrock, Google Cloud's Agent Platform, and Microsoft Foundry, and needs enabling on Team and Enterprise plans.